A university lab manager, Dr. Okafor, runs Claude Code on shared teaching machines. For an introductory course he wants students working without external tool connections, and asking each of them to delete their own setups has not worked.

Claude Code's way to disable MCP is a `managed-mcp.json` file with an empty server map, deployed by an administrator:

```json
{
  "mcpServers": {}
}
```

With this file in place, no MCP servers load except those that still load under exclusive control, the mode that `managed-mcp.json` puts Claude Code in. Those exceptions include servers provided through the `managedMcpServers` managed setting, in-process servers registered by the app that started the session (such as the VS Code extension's own server), and the server Claude Code creates when a mod adds tools. Dr. Okafor should expect these to remain after he deploys the file.